A software developer who uses Anthropic's math-olympiad plugin for competition problems wonders what guidance its solving agents have when the obvious attack on a problem goes nowhere. That guidance is in a reference file in the claude-plugins-official GitHub repository:

```
plugins/math-olympiad/skills/math-olympiad/references/solver_heuristics.md
```

Its title is "Solver Heuristics (Pólya + Olympiad Practice)". It is written for solver subagents and describes its contents as "the moves to try when the direct approach stalls." The file covers Pólya's core moves from "How to Solve It", olympiad-specific moves, geometry-specific moves, a trap in polynomial recurrences, advice for answers involving √n or log n, and a Look Back phase for after a proof is found. The plugin, a competition math solver with adversarial verification, installs with:

```
/plugin install math-olympiad@claude-plugins-official
```